**Registering an MCP App's tools and resources once for every host**

A server whose MCP App (interactive UI shown in the conversation) runs in Claude and in other hosts that support MCP Apps does not need a separate registration per host. The MCP Apps SDK can generate every host's metadata from a single server-side registration. To get that, register each tool with `registerAppTool()` and each resource with `registerAppResource()`. The `ui.domain` field, the app's sandbox origin, still has a different format in each host.